**Q: I got the road trip planner quickstart running and it answers fine, but each reply pops in all at once. The README promised token-by-token streaming, and I see no error anywhere. What am I missing?**

Two causes produce that behavior in this Claude Managed Agents quickstart. The first is that your org's streaming gate is closed. Token-by-token rendering depends on the `event_deltas` parameter on the session's event stream, and for an ungated org `event_deltas` is silently ignored, which is why no error shows. The second is an older SDK, whose stream parser drops the `event_start` / `event_delta` events because it does not recognize them. The road trip planner's debugging guide advises confirming that the org is enrolled in the Managed Agents update and upgrading `@anthropic-ai/sdk`.